Before her team adopts a sandbox for agent tools, an engineering manager asks which known rough edges they would meet.

The openshell-policy reference in anthropics/claude-quickstarts numbers eight in its ISSUES.md, seen on NVIDIA OpenShell 0.1.2 unless marked otherwise and awaiting confirmation by OpenShell's maintainers:

1. OCSF JSON, the structured audit trail, is never written under the docker driver.
2. The log stream carries OCSF events as text only.
3. The policy advisor guide never reaches the workload.
4. Draft policies carry both `port` and `ports`, which the prover rejects.
5. `config preflight` passes a docker-driver TLS config that cannot start.
6. A crash-looping gateway leaves a container that blocks its next start.
7. Denied connections are refused, not answered with the documented 403.
8. Docker Desktop needs the gateway on the VM's host network, which is undocumented and a setup trap on macOS.